A Go backend for a farm irrigation planner asks Claude to gather forecasts and then write a watering schedule. The first reply is a short tool call, but the schedule needs more room. The developer wants a small output limit at the start and a larger one afterward, without building a second conversation.

The Go SDK's tool runner, a beta helper that runs Claude's tool calls and manages the conversation, exposes its request parameters as a public `Params` field. The code advances the runner by calling `NextMessage(ctx)`, and any modification to `runner.Params` between those calls applies to the next API request. Raising the limit takes a plain assignment:

```go
for {
	message, err := runner.NextMessage(ctx)
	if err != nil {
		log.Fatal(err)
	}
	if message == nil {
		break
	}
	runner.Params.MaxTokens = 2048 // used by the next request
}
```

The Go runner still appends the assistant message and tool results after this change.